Amira Learning treated safety as equally important to performance when it selected Claude for its Amira reading tutor, according to Anthropic's case study. Chief AI Scientist Ran Liu said, "We know Anthropic prioritizes safety and accuracy in their models." Language ability also mattered. Liu said Claude has consistently performed well with language tasks, which makes it well suited to the dialogues behind Amira's comprehension tutoring. The case study does not say which Claude version Liu meant.